**Q: Our analyst is leaving next week. Do the Claude artifacts she shared with the whole company disappear?**

No. Artifacts shared with your organization stay shared after their creator leaves. Whether they remain on Explore depends on the plan. On Enterprise plans, they stay on Explore only if someone turned on "Show on Explore," an owner added them, or they're featured. On Team plans, any that were showing on Explore stay there. An owner or Admin can remove them. If an artifact should no longer be shared at all, an Owner or Primary Owner can stop sharing or delete it under Published artifacts in Organization settings > Artifacts, except for legacy artifacts, which aren't listed there.